**Q: I've run ACL-based systems for years. I assume that if a channel member can't open a repo, they can't get Claude Tag to read it for them either?**

That assumption doesn't hold for Claude Tag. A channel member without direct access to a repo can ask Claude to read it, provided the channel's profile grants Claude that permission. Claude Tag's access model, agent identity, departs from per-user Access Control Lists. It replaces the question "what can this user do?" with "what can this agent do in this compartment?" Anthropic acknowledges that this is unusual, but it considers the change a necessary step toward an access model that works for autonomous, multiplayer agents.